Parts of the core research, analysis, and artifact-generation experience on Rogo, the finance AI platform, ran on two Anthropic models at the time of Anthropic's customer Q&A with the company. Strib Walker, Rogo's Head of Product, named them as Claude Opus 4.7 and Claude Sonnet 4.6 and described them as integrated across the Rogo platform.